Priya runs operations at a startup and spends every Monday gathering numbers from finance, notes from recruiting and plans from the CEO, then boiling them down into one page by hand. Her engineer wants to automate the job but doubts that a single prompt can cover so many areas.

The Claude Agent SDK fits this job, and the Claude Cookbook notebook "The chief of staff agent" (published September 12, 2025) shows the design. It builds a multi-agent system using subagents, hooks, output styles and plan mode. The example is an AI Chief of Staff for a 50-person startup that has just raised a $10M Series A. That agent coordinates specialized subagents for different domains, such as a `financial-analyst` and a `recruiter`, aggregates insights from multiple sources, and delivers executive summaries with actionable recommendations. Priya's engineer can follow the notebook, which adds the features one at a time.